`Header` and `Footer` are the `docx` JavaScript library's classes for the text at the top and bottom of pages. Each entry in a Document's `sections` array sets them under `headers.default` and `footers.default`, with Paragraphs as children. The resume-generator demo's `docx-js.md` tutorial (anthropics/claude-agent-sdk-demos) builds a "Page X of Y" footer from `PageNumber.CURRENT` and `PageNumber.TOTAL_PAGES`:

```javascript
headers: {
  default: new Header({ children: [new Paragraph({
    alignment: AlignmentType.RIGHT,
    children: [new TextRun("Header Text")]
  })] })
},
footers: {
  default: new Footer({ children: [new Paragraph({
    alignment: AlignmentType.CENTER,
    children: [new TextRun("Page "), new TextRun({ children: [PageNumber.CURRENT] }), new TextRun(" of "), new TextRun({ children: [PageNumber.TOTAL_PAGES] })]
  })] })
},
```